**One trusted address for granting key access to Anthropic**

Email and chat are never valid sources for the principal that gets access to a Google Cloud KMS key on Anthropic's behalf. For Claude's customer-managed encryption keys (CMEK), exactly one service account qualifies. Users of gcloud write it after `serviceAccount:` in the `--member` flag, while the Google Cloud console's **New principals** field takes it as shown:

```text
anthropic-cmek-client-us@gcp-anthropic-cmek-clients.iam.gserviceaccount.com
```